**Claude usage limits as a "conversation budget"**

A usage limit in Claude works like a "conversation budget" for a given period of time. It determines how many messages you can send to Claude, or how long you can keep working with Claude Code, before you need to pause and wait for the limit to reset. The limit concerns the total amount of interaction over time, which sets it apart from length limits, the ones that depend on how much fits in a single chat.